**Writing Claude Code managed settings for a single RBAC group**

Giving one RBAC (role-based access control) group its Claude Code managed settings takes a POST to /v1/organizations/claude_code/managed_settings/rbac_groups/{rbac_group_id}, and a GET there reads them back. A developer using the Anthropic Python SDK might look for `create` or `update` on the beta `rbac_groups` resource, but the writing method is named `set`. Reading is done with `retrieve`. A `BetaClaudeCodeRBACGroupManagedSettings` comes back from each.

```python
groups = client.beta.organization.claude_code.managed_settings.rbac_groups
written = groups.set(rbac_group_id, **params)
read_back = groups.retrieve(rbac_group_id)
```